**uvicorn lingers after SIGTERM while sessions are running**

*We host a Python webhook handler for Claude Managed Agents self-hosted workers (beta) on FastAPI. After SIGTERM, our cleanup takes ages to begin. What controls that?*

The ordering inside uvicorn. Your cleanup coroutine, which cancels the in-flight work tasks, looks like this in Anthropic's sample:

```python
async def shutdown() -> None:
    for task in inflight:
        task.cancel()
    await asyncio.gather(*inflight, return_exceptions=True)
```

It should be awaited from the host's shutdown hook. In FastAPI that's the ASGI lifespan shutdown, meaning the code following `yield` in the lifespan, and uvicorn runs it on SIGTERM. However, uvicorn first lets open requests complete, and the sample handler keeps its request open while it awaits queued work. Set `--timeout-graceful-shutdown` to put a bound on that wait.